An engineer on a sports-recap generator divides the day by the number of Claude API requests, finds the average gap longer than the prompt cache's TTL (the time an entry stays alive), and concludes that caching would never hit. In reality, most requests arrive in clusters right after matches end.

The average-gap comparison is a poor estimator because it ignores burstiness. Inside a post-match cluster the gaps are short even though the daily mean is long.

Two methods beat it when usage data is missing. With logged request timestamps, simulate the TTL walk: sort them and count a hit whenever the gap to the previous request is <= TTL, because reads refresh the entry. With only aggregate volume, approximate using Poisson arrivals, hit rate ~ `1 - e^(-lambda·TTL)`, where lambda is requests per second. The timestamp walk is the one to use if this engineer has the logs.